**What survives when the time limit interrupts a remote turn**

If a Linux SSH host's unattended time limit (Claude Desktop 6.6395.0 or later) is reached in the middle of Claude's work, the conversation survives but the running turn does not, and its shell commands and background tasks go with it. Sending a message or selecting **Try again** gets the remote session moving again. The text that the Claude Desktop user sees in this situation is `Claude Code on <host> stopped before finishing`.